**Logo Generator: a brand mark studio for Claude**

Logo Generator is a plugin listed in the Claude marketplace, where it is described as a "brand mark studio." A brand mark, in the plugin's sense, has two parts. One is a symbol, which is the graphic element, and the other is a wordmark, which is the brand's name drawn as lettering. The plugin draws both, and it works from two inputs that the user supplies: a brand name and a palette, meaning the set of colors that the brand uses. The symbol is vector artwork, which is artwork defined by shapes and paths rather than by a grid of pixels. The results are saved in the user's MegaScenes library.

The marketplace listing also makes a claim about method. It says of the plugin's output: "Brand marks drawn without a generative media model." A generative media model is a model that produces media such as images as its output, and by the listing's account the plugin does not use one to draw its marks.

Two components are included with Logo Generator. The first is named Logo Generator Megascenes, and it connects to megascenes.com. The second is named brand-mark-drawing-megascenes. The MegaScenes name therefore appears in both components as well as in the library where the symbol and wordmark are saved. The listing carries an "Add to Claude" link, which opens in a new tab.